**Worked example: mapping an onboarding process with the Lucid plugin for Claude**

Suppose an operations team wants a map of how new hires are onboarded. The team adds Lucid, a plugin from the Claude marketplace (claude.com/marketplace/plugins/lucid) for creating diagrams, flowcharts, process maps and whiteboards that remain editable by the team in Lucidchart and Lucidspark. Three of the plugin's skills match the stages of this job, going by their descriptions in the marketplace listing.

**Starting the document.** The map will be a new document, which is the subject of find-and-use-lucid-templates. That skill is a guide to how and when template documents should be used, so that a new document fits company standards and user preferences, follows best practices and has stable formatting.

**Drawing the process.** Onboarding consists of steps and decisions, and a view of that kind is the stated condition for lucid-create-flowchart. The skill creates Lucid flowcharts and process maps, including ownership swimlanes, which here would group the steps by who owns them. It also edits: if the team later needs a step inserted or the branches reorganized, those changes are part of the same skill's description.

**Making the work reusable.** Once the map is done, a team member asks to write a Lucid skill for maps like it. Requests of this kind are what creating-lucid-skills is meant for. It creates a reusable workflow skill for Lucidchart or Lucidspark, or improves one, and it has three possible starting points: a task description, an example board or existing instructions. The team could describe the mapping task in words or supply instructions that it already has.